**The tunnel token in a Docker Compose deployment of MCP tunnels**

MCP tunnels for Claude Platform, currently in research preview, can run on a VM as a set of containers managed by Docker Compose. One of those containers, cloudflared, needs a credential called the tunnel token, and it receives that credential through the environment variable `TUNNEL_TOKEN`.

The compose file takes the variable from the host environment and supplies no default value. An export made in one terminal session therefore doesn't carry over: each new shell needs it again, and so does a host that has rebooted.

Where the value comes from depends on how the tunnel was provisioned. With programmatic access, the token is read from a file in the deployment directory. In the manual flow, it is the string that the operator copied from the Claude Console.

```bash
# Programmatic access
export TUNNEL_TOKEN=$(sudo cat data/tunnel-token)

# Manual flow
export TUNNEL_TOKEN='eyJ...'
```

One token serves every replica. To spread a deployment across VMs, an operator copies `mcp-tunnel/` to each machine, sets the variable there and runs `docker compose up -d`. The certificates are shared across replicas in the same way.

Sharing makes manual rotation a task that touches every host. Clicking **Rotate token** on the tunnel detail page in the Console invalidates the current token at once. Until a host has the new `TUNNEL_TOKEN` and has run `docker compose up -d cloudflared`, any restart of its cloudflared container, from a crash or a reboot, leaves it unable to reconnect. Each host should be updated promptly after the click.